Nadia, a communications writer, opens a tagged announcement in Word and asks Claude to tighten it. The pane shows a message and does nothing else. A colleague says Claude briefly helped with a similar document last week.

Both experiences match sensitivity label blocking, a beta feature for Enterprise plans that blocks chosen Microsoft Purview sensitivity labels. In Claude for Excel, PowerPoint, Word, and Outlook, Claude doesn't work with an open document, email, or draft that has a blocked label or whose label it can't check, and the pane displays a message instead.

One exception could explain the colleague's story. If an add-in can't load the organization's list of blocked labels, Claude may read and work with blocked content until the list loads. Administrators should allow for that gap and keep the organization's own access controls in place.